A first Kubernetes install fails for a podcast network that wants Claude to query its episode archive, and the engineer's habit is to rerun the command and hope.

For an MCP tunnel in Claude Enterprise, the setup component records why it stopped. It logs `init failed` with the cause. On a Helm install, read that log with this command:

```bash
kubectl -n mcp-tunnel logs job/mcp-tunnel-setup
```

An install with another name uses that name in place of `mcp-tunnel`.

Sometimes a status such as 401 follows the words `registering certificate`. In that case, the fix is the one for that status. The order of work is to read the cause, correct it, and then run setup again, unless the fix for that error gives another step. A 400 for an archived tunnel is one example, since it calls for a new tunnel.